**Choosing between guaranteed and preferred advice length**

Some applications must guarantee an upper bound on the cost or latency of a consult, while others just prefer shorter advice that is not cut mid-thought. The first need calls for an enforced ceiling. The second calls for asking the advisor model to be brief in the user message, alone or combined with that ceiling. In Claude Platform's beta advisor tool for the Messages API, the enforced option is the tool-level `max_tokens`, shown in Python:

```python
tools = [{"type": "advisor_20260301", "name": "advisor", "model": "claude-opus-5-6", "max_tokens": 2048}]
```